To see the old and new values after an admin edits a GitHub Enterprise (GHE) configuration, compare paired fields in the Compliance API feed. A rename fills `previous_display_name` and `display_name`. A port change fills the numbers `previous_port` and `port`, and a change of active state fills the booleans `previous_is_active` and `is_active`. GitHub App changes use `previous_github_app_client_id` with `github_app_client_id`, and the numeric `previous_github_app_id` with `github_app_id`. Unchanged settings get no pair. All of these fields belong to the `ghe_configuration_updated` activity from `GET /v1/compliance/activities`.